A freelance consultant who builds HubSpot reports for a dental supply distributor needs to know which fields get filled when an email conversation is recorded on a sale.

The log-email example in the crm-autopilot skill, part of Anthropic's small-business plugin, lists them. The skill writes an email activity on the deal with three properties and two associations. With the example's made-up data:

- `hs_email_subject`: Acme Q2 pricing follow-up
- `hs_email_text`: "Sarah confirmed 50 seats at USD 360/seat (USD 18K). Signed SOW coming Friday."
- `hs_timestamp`: yesterday, 4:12pm
- Associated contact: Sarah Lin
- Associated deal: Acme Q2 Expansion

The subject property holds the thread's subject line. The text property holds a short summary, not the full transcript. The timestamp is the time of the latest message in the thread, so a report built on it would date the activity by that message.